**Can I paste my existing validation regexes into a Claude schema's `pattern`?**

*They already work in my backend, lookaheads and all, so I expect they'll carry over unchanged.*

Some won't. The `pattern` keyword in Claude structured outputs leaves out four groups of regex features:

- Backreferences to groups, such as `\1` and `\2`
- Lookahead and lookbehind assertions, such as `(?=...)` and `(?!...)`
- The word boundaries `\b` and `\B`
- Complex `{n,m}` quantifiers with large ranges

Simple patterns work well, whereas complex ones might result in 400 errors from the Claude API. You can put a simplified pattern in the schema and keep running the lookahead version in your backend. Some rules differ on Claude 5.5 and earlier models.